When moving an application from an earlier Sonnet model to Claude Sonnet 5.6, retest how much effort each request gets. Two things changed: the calibration of the levels differs from Claude Sonnet 5.5's, and an unset value now means `medium`, which sits one level under what earlier effort-capable Sonnet models used. The choice matters because adaptive thinking never switches off on this model. Thinking depth and per-request cost are governed chiefly by the Claude API's effort parameter, set through `output_config.effort`.